On Amazon Bedrock, callers that are an IAM user or a root user received their own caller types in the 2026-12-16 release of Anthropic's `ant` command-line tool. That release, numbered 2.21.0, was also the one that supported telemetry destinations without beta. While those destinations were still beta-only, 2.19.0 had extended them on 2026-12-10 with a field named `delivery_health.traces`.